**What deleting a domain entry does in Claude Tag**

In Claude Tag, Claude's network requests pass through Agent Proxy, the product's network layer, which compares them with the domain entries in attached Bundles. An allow entry lets a matching request through, and a block entry refuses it. The Claude Tag API (beta, limited to Claude Enterprise organizations) can delete an entry by ID. In Python:

```python
client = anthropic.Anthropic()

deleted = client.beta.organization.claude_tag.bundles.domains.delete(
    "apr_01Tk7mWb4XcQ9dF2yLs8Vn3e",
    bundle_id="capp_011CZkZjLP1cWxj5EtMmdgbq",
)

print(deleted.bundle_domain_id)
```

The confirmation names the removed entry:

```json
{
  "type": "bundle_domain_deleted",
  "bundle_domain_id": "apr_01Tk7mWb4XcQ9dF2yLs8Vn3e"
}
```

Deletion doesn't settle whether the hosts are reachable. That question passes to three things: the entries that remain, the credentials, and the environment, which is the sandbox that Claude works in and has its own network access setting.

It follows that removing either kind of entry can give Claude more access. The block case is intuitive: the environment might allow what the entry used to refuse. The allow case is less obvious. An allow entry that names a host and permits only some methods or paths causes Agent Proxy to refuse unmatched requests to that host. With the entry gone, a permissive environment might let those requests through.

All of this presumes that traffic really goes through Agent Proxy. Domain entries depend on it, and a self-hosted environment might bypass it.